**`cache_creation_5m_tokens` and `cache_creation_1h_tokens`**

On Cowork's `api_request` OpenTelemetry event (Team and Enterprise plans), these two attributes divide `cache_creation_tokens`, the tokens used for cache creation, by cache lifetime. `cache_creation_5m_tokens` is the portion written with a 5-minute lifetime, and `cache_creation_1h_tokens` is the portion written with a 1-hour lifetime. Claude Desktop 3.1623.0 and later send them. When the API response doesn't report the split, both are `0`, even if `cache_creation_tokens` is above zero. A deployment that uses an LLM gateway should confirm that the gateway returns the `cache_creation` object in each response's `usage`.